Keeping the user's API key private is the stated benefit of the OAuth sign-in used by a B2B lead plugin on the Claude marketplace. That plugin is Enrichley, which offers People Search, Company Lookalike, Email Finder and Email Validation. Anyone who wants to use it in Claude must hold an Enrichley account with a subscription that is active.